YUV420 (I420) is the raw video format of the Zoom Meeting SDK on Linux. The Linux reference in the partner-built Zoom plugin (`anthropics/knowledge-work-plugins`) describes it as a contiguous planar format with no strides, made of a Y plane, a U plane and a V plane. The sizes in bytes are:

```
Y plane:  width * height
U plane:  (width/2) * (height/2)
V plane:  (width/2) * (height/2)
Total:    width * height * 1.5
```